**The "Delete account" button in Claude's "Start fresh" flow**

"Delete account" is the final click when you close a personal Claude account with "Start fresh," the option that moves none of your work into your Team or Enterprise organization. It comes after you've chosen between "Download your data" and "Delete your data." You confirm, click "Delete account," and the action can't be undone. Only the personal account is closed. Your organization account isn't affected, even though you start the process from inside it.